The **Enterprise Frontier Safeguards** card, found under **Programs** in the Verification Portal (portal.anthropic.com), is where a company accepts the current terms for Enterprise Frontier Safeguards (EFS). These terms cover the company's own use of EFS as well as its customers' use. Other terms cards in the portal belong to separate terms. The company follows the card's setup steps until they send it to the Claude Console.